**Q: Triangulation types in Anthropic's synthesize-research skill?**

There are three. The synthesize-research skill in Anthropic's product-management plugin (GitHub repository anthropics/knowledge-work-plugins) uses triangulation to mean strengthening user research findings by combining multiple data sources. Methodological triangulation asks the same question through different methods, for example interviews plus a survey plus analytics. Source triangulation keeps the method the same and varies the participants or segments. Temporal triangulation looks at the same observation at different points in time. What separates the three is the thing that changes: the method, the people, or the moment.